Creating or editing an ad campaign on six platforms, namely Google Ads, Meta, Microsoft Advertising, TikTok, LinkedIn and Snapchat, can be done by conversing with Claude. One condition applies across all of them: nothing goes live until a human has approved it. The capability comes from the write actions, as opposed to read-only access to campaign data, that Supermetrics built into its Claude connector for marketers.